**I can't get the old key back on our Google Cloud Storage bucket. Should I just start over?**

*Our customer-owned storage bucket for Enterprise Frontier Safeguards has the wrong default key and I can't revert it. My plan is to spin up a fresh bucket tonight and tell Anthropic afterward if anything breaks.*

Reverse that order. Contact your Anthropic account team first. Only after that should you register a new bucket under a new name and apply a new setup file from a new empty folder.

The same advice holds if you could revert but would rather use another key. In Enterprise Frontier Safeguards (beta) on Claude Platform, each attach of a Google Cloud Storage bucket checks its default key against the one it had at activation.